Five steps carry a topic from first breakdown to final report in the research agent of Anthropic's claude-agent-sdk-demos repository. In order, they are titled Break Down the Topic, Parallel Research, Source Quality, Output Requirements and Synthesis, and a set of Quality Standards follows them. This sequence is the research strategy written into the demo's `/research` slash command, which starts a focused research session on any topic.